The HIPAA configuration for Claude Code (local mode) and Cowork (local mode), applied to both products on a HIPAA-ready Claude Enterprise plan, makes three surfaces Eligible Services under Anthropic's Business Associate Agreement (BAA): Claude Code in the terminal, Claude Code in the Code tab of Claude Desktop, and Cowork in Claude Desktop. Anthropic keeps requests from both products under standard retention. Members can therefore use Covered Models, such as Claude Fable 5, which require 30-day data retention.